**Why huge screenshots fill a Claude Code request sooner**

Noor, a game UI designer, pastes full-resolution screenshots of menu screens into Claude Code. Her teammate pastes small cropped ones and gets much further into a session before older pictures drop out. Noor had assumed that only the number of pictures mattered.

Two separate limits apply to images and PDFs in each Claude Code request. The API limits how many images and PDFs one request can carry, and the current numbers are listed under Request limits in the API docs. Claude Code adds its own cap on the total size of the images and PDFs in a request. Because of that size cap, large screenshots reach the limit with fewer images than small ones. Noor can fit more images by sharing smaller crops. When the next request would pass either limit, Claude Code removes a batch of older images and PDFs from what it sends.